**Test plan: request builder and citation resolver for Claude citations**

Scope: a library that assembles Messages API requests with the citations feature (which links Claude's claims to passages in supplied documents) and converts returned locations into links. The fixture request holds, in order, a PDF brochure, a plain text notice and a custom content document made of four developer-supplied blocks.

**T1. Uniform enablement.** Confirm that the builder sets `citations.enabled=true` on all three documents. Add a case where one document lacks the setting and check that our builder refuses to send it, because enabled and non-enabled documents can't share a request.

**T2. Document lookup.** Document indices start at 0 and run over all documents in the original request. Index 0 must resolve to the brochure, 1 to the notice and 2 to the custom content document.

**T3. PDF pages.** Page ranges are 1-indexed. A range that begins at 1 must open the first page, not the second.

**T4. Character offsets.** Plain text citations use 0-indexed character ranges. A range starting at 0 must begin at the notice's first character.

**T5. Block ranges.** Custom content ranges are 0-indexed and refer to the content list as we provided it. A range starting at 3 must select the fourth block.

**T6. Range ends.** Page, character and block ranges have exclusive ends, so the end value itself must not be highlighted.

**T7. Images.** The brochure contains a map. No test should expect a citation to it. The API extracts a PDF's text and chunks it into sentences, and Claude can't cite images.